**Q: A colleague told me the free Claude Pro trial on Anthropic's Excel and PowerPoint webinar page needed no card and just lapsed at the end. Was that how it worked?**

No. The 30-day Claude Pro free trial offered on the page for Anthropic's webinar "Best Practices: Claude for Excel and Claude for PowerPoint" required a valid payment method. The offer expired April 1 and ended 30 days after redemption. Once the trial was over, the subscription renewed automatically at the then-current Claude Pro price, plus applicable taxes, until the user cancelled. Cancellation was possible anytime in account settings, and the offer was subject to the Consumer Terms of Service.